`ChatPrivilege.NoOne` and `ChatPrivilege.EveryonePublicly` are the restricted chat privileges in the Zoom Video SDK for Web: the host can disable chat entirely or allow public messages only, so apps should check the privilege. The React `Chat` example in the Zoom plugin (anthropics/knowledge-work-plugins) responds to `NoOne` by disabling the text input, the Send button and the receiver dropdown, and by showing "Chat has been disabled by the host". Under `EveryonePublicly` it disables the receiver dropdown as well.

```typescript
const isDisabled = privilege === ChatPrivilege.NoOne;

// receiver <select>
disabled={isDisabled || privilege === ChatPrivilege.EveryonePublicly}
```